**Q: I can create Claude Enterprise groups through the Admin API, so I assume I can create a custom role and attach it to a group the same way. Which endpoint does that?**

There isn't one. For Claude Enterprise, the Admin API reads custom roles and their group attachments but cannot change either. Both are managed in claude.ai organization settings at https://claude.ai/admin-settings.

The API still handles the surrounding work. It can create, rename and delete groups at `/v1/organizations/rbac_groups`, and add or remove group members. It can show which custom roles are attached to a group, and it can return a role's permissions from `GET /v1/organizations/rbac_roles/{rbac_role_id}/permissions`. A workable split is to define roles and attach them to groups in the settings, then automate group membership through the API.